A site reliability engineer named Yusuf notices that monitoring data from his organization's Office agents has stopped arriving in his dashboards. He hopes a change log will show when the export settings were edited and what address was entered.

The Claude Compliance API activity feed covers the first part. `org_office_agents_otlp_settings_updated` records that the organization's Office agents OpenTelemetry monitoring export settings were updated:

```
GET /v1/compliance/activities?activity_types[]=org_office_agents_otlp_settings_updated
```

The record includes `actor` and the optional `created_at`, plus an optional `new_otlp_protocol` field (a string or null) that he can compare with `previous_otlp_protocol`. It will not reveal the address, because the export endpoint itself is never included in the record. The `otlp_endpoint_change` field tells him only whether the endpoint was set, changed or cleared, so Yusuf has to get the actual value elsewhere, for example from the person shown in `actor`.